Control over the prebuilt tools in Claude Managed Agents ranges from coarse to fine. The whole `agent_toolset_20260401` can be switched on together. A single tool can be turned on or off by setting `enabled` to `true` or `false` for it. For `web_fetch` and `web_search`, on or off is not the only option, because these web tools can also be restricted by domain through `allowed_domains` and `blocked_domains`.